A film post-production studio's checker has three outcomes: pass, block and "needs a human". Its developer wired the third to return `"action": "review"` and mapped hard blocks to HTTP 403. Requests that should have stopped still reached Claude.

The studio uses Inference hooks, a Claude Enterprise feature where Anthropic calls the organization's AI security server for a verdict. Only HTTP 200 with a parseable verdict counts. A 403, like any non-200 status, is a webhook failure and not a deny, and so is any `action` other than `allow` or `deny`. After a failure, the organization's **Failure handling** setting decides; under **Allow the request**, the request proceeds uninspected.

The fix is to collapse the outcomes into two and send blocks with status 200:

```json
{"action": "deny", "deny_reason": "Held under studio rules."}
```